# Choosing between PreModelSwitch and PostModelSwitch in Claude Code

Claude Code offers two hook events around a change of model, and both require v2.1.251 or later. The choice depends on whether the goal is to control the change or to respond to it.

**To stop or gate a switch, use `PreModelSwitch`.** It runs before a switch that the user or a client requested, and it can cancel the switch, ask for confirmation, or let it continue. Exit code 2 cancels, as does a top-level `decision: "block"`. Failure modes matter for a gate. A handler that misses its timeout, 30 seconds by default, blocks the switch. One that exits with a code other than 0 or 2 and no valid JSON output causes a non-blocking error and the switch goes ahead, apart from hooks whose failure blocks it.

**To give Claude guidance for the new model, use `PostModelSwitch`.** It fires once the session's model has changed, so blocking is impossible. It suits an organization-wide instruction that applies on certain models, and it avoids editing every CLAUDE.md.

**To see changes that Claude Code makes on its own, use `PostModelSwitch`.** Besides requested switches, it runs after an automatic model fallback, after a setting such as `opusplan` enters or leaves plan mode, and after the model is restored on resuming a session. PreModelSwitch does not run for automatic fallbacks or for restores on resume.

**A turn served by a fallback model chain does not trigger `PostModelSwitch`.** That substitution lasts a single turn, and the session's model stays the same.

Matchers follow the same rules for both events and are tested against the canonical name of the destination model. A PostModelSwitch matcher of `.*opus.*` therefore fires whenever the session lands on any Opus model.